Tomás builds a TypeScript design-feedback tool that reaches Claude directly for some customers and through Vertex for others. He plans to bump only the core library for API version `2026-10-21` and leave the Vertex add-on untouched.

The core upgrade is right: `@anthropic-ai/sdk` 1.0.0 is the first TypeScript SDK version to use Claude API version `2026-10-21`. Leaving the add-on behind is the mistake. Earlier versions of `@anthropic-ai/vertex-sdk` need a version of `@anthropic-ai/sdk` below 1, so his package manager would install a second, older copy of the core library just for it. Version 1 of the add-on needs v1 of `@anthropic-ai/sdk`, so both move in the same upgrade.

The same pairing holds for `@anthropic-ai/bedrock-sdk`, `@anthropic-ai/foundry-sdk`, `@anthropic-ai/aws-sdk` and `@anthropic-ai/google-cloud-sdk`. Any of them in use goes to v1 together with the core package.